**Refused prompts and shared tokens with in-app cloud sign-in**

A developer whose prompts are all refused by Claude Code, despite having personal cloud credentials, may be on an Enterprise Admin Console connection where Claude Code handles the cloud sign-in in-app. Those personal credentials aren't used to sign model requests there, and prompts stay refused until the developer signs in with `/login`. Admins should tell developers about the change beforehand. Under in-app Workforce Identity or Entra ID sign-in (Claude Code 2.1.345 and later), the developer's access token can also go to the organization's OpenTelemetry collector. That happens when **Collector authentication** is set to **Reuse the inference credential**.